No long-lived admin secrets on laptops is the house habit at a sailing-weather app, so its developer uses browser-style logins. Her current login is tied to a project workspace and gets blocked whenever she edits organization-level webhooks.

She needs an `org:admin` OAuth token bound to no workspace. In Anthropic's Admin API, tokens bound to a workspace other than the Default Workspace can't use `/v1/organizations/webhooks`; unbound ones can. The `ant` CLI issues one when three conditions hold: the profile is new, `org:admin` is the only scope, and the base URL is passed.

```bash
ant auth login --profile org-webhooks --scope "org:admin" --base-url https://api.anthropic.com
unset ANTHROPIC_BASE_URL ANTHROPIC_API_KEY
export ANTHROPIC_AUTH_TOKEN=$(ant auth print-credentials --profile org-webhooks --access-token)
```

Unsetting `ANTHROPIC_BASE_URL` keeps a proxy named there from receiving the admin token. Unsetting `ANTHROPIC_API_KEY` stops the key from taking precedence. The token is short-lived; a 401 means exporting it again.